`web_search_tool_result_error` is the `type` of the error object that can be the `content` of a `web_search_tool_result` block in the Claude API's beta Messages endpoint (POST `/v1/messages`). Its `error_code` takes one of six values: `invalid_tool_input`, `unavailable`, `max_uses_exceeded`, `too_many_requests`, `query_too_long` or `request_too_large`.

```json
{
  "type": "web_search_tool_result",
  "tool_use_id": "srvtoolu_01abc",
  "content": {"type": "web_search_tool_result_error", "error_code": "query_too_long"}
}
```